**Setting `CMA_SANDBOX_WORKSPACE_KEEP` or `dispatcher.retentionDays` back**

`CMA_SANDBOX_WORKSPACE_KEEP` (Docker Compose) or `dispatcher.retentionDays` (Kubernetes), set to `0` for a self-hosted Claude Managed Agents restore, goes back to your noted value only after your usual limit has passed since the restore. On some older releases, also wait until you upgrade again. Sessions that have been idle for longer then lose `/workspace`, so first reset the idle time of those that you unpaused. Where you noted no value, remove the setting from `.env` so that the default applies. On Kubernetes, `0` is the default, so leave it in that case.